The study-plan skill in the law-student plugin of Anthropic's claude-for-legal repository states that it does not guarantee a pass: "The plan is a scaffold. The work is on you." It also says that it does not predict the exam. Its cram mode, which prioritizes high-yield topics over full coverage, uses historical subject frequency, and a high-yield topic is not guaranteed to be tested.